**Worked example: taking a Team Chat demo toward production**

A developer named Priya builds a browser demo on the Zoom Team Chat API. She follows the Team Chat OAuth setup example from the partner-built Zoom plugin in the anthropics/knowledge-work-plugins GitHub repository, which covers OAuth for this API and its user-level actions.

In the demo, her callback page, the page reached after the user consents, writes the token to localStorage and redirects back to the app. That is the storage the example suggests for a demo. When she prepares for production, she moves the token to a database, since the example names a server session or a database for that setting.

During the move she changes her callback URL in the code but leaves the Zoom Marketplace configuration alone. The next attempt to trade the authorization `code` for tokens fails with `Invalid redirect`. According to the example, that message means the redirect URL in the code exchange differs from the one configured in the Marketplace. She updates the Marketplace entry so that both agree.

Later she changes the app's scopes, the permissions it requests, and a tester who had connected earlier hits `Invalid access token, does not contain scopes`. The example lists two explanations for this error: scopes are missing on the app, or the user did not re-consent after a scope change. Priya confirms that the app has the scopes it needs, which rules out the first explanation, and she asks the tester to consent again.